**The sign-in type where Claude Code's refresh token can't be turned off**

An administrator searching the **Connection** page for a way to stop Claude Code's browser sign-in from keeping a refresh token will find none for one sign-in type. Its scopes can't be edited and contain `offline_access`, so the refresh token Microsoft Entra returns is stored by Claude Code once browser sign-in replaces the Entra broker. That type is in-app Entra ID sign-in.